# Decision guide: one-shot container or long-lived server for a Claude Agent SDK agent

The Claude Cookbook notebook "Hosting your agent" (May 22, 2026) runs its Python Claude Agent SDK research agent in Docker in two modes, and a single `research-agent` image serves both.

**What the image contains.** It starts from `python:3.11-slim` and works in `/app`. Node.js comes from the NodeSource `setup_20.x` script, and `npm install -g @anthropic-ai/claude-code@2.1.140` adds Claude Code globally at a pinned release. Python packages arrive through `pip install --no-cache-dir -r hosting/requirements.txt`. The build copies `research_agent/` and `utils/`, plus `hosting/run_once.py`, `hosting/server.py` and `hosting/entrypoint.sh`, and ends with `chmod +x hosting/entrypoint.sh && touch hosting/__init__.py`.

**Choose ephemeral mode when each invocation is independent**, as with a cron job, a queue worker or a CI step. With no `serve` argument, the entrypoint uses `run_once.py`, which answers `$PROMPT` and exits. Every run begins a fresh session.

```bash
docker run --rm --env-file hosting/.env \
  -e PROMPT='What is the Claude Agent SDK, in one paragraph?' \
  research-agent
```

**Choose hybrid mode when callers ask follow-up questions.** Here `server.py` stays running, and a prompt posted to a previously used `/sessions/{session_id}/messages` path resumes that conversation. The history also outlasts the process, because Docker Compose mounts `./sessions` at `/data`:

```bash
cd hosting/docker && docker compose restart && sleep 3
curl -N -s -X POST http://localhost:8000/sessions/demo-1/messages \
  -H 'Content-Type: application/json' \
  -d '{"prompt":"Summarize what we have discussed so far."}'
```

In the recorded run, `claude-sonnet-4-6` summarized both turns from before the restart. The hybrid server has no authentication, so it relies on a gateway for that.